Text on any subject and video of any scene are two outputs that an end customer can steer, and each comes from a promptable offering on Claude Platform. The platform assigns the promptable or non-promptable label according to what end customers can do. A product where users request a document and direct changes to any part of it is an open-ended drafting tool. A product that turns a user's description of a scene into a video is a video generator. The typical version of each is classified as promptable.